Before signing a Claude account out everywhere, consider whether a continuous integration (CI) setup runs Claude Code on that account. The sign-out reaches beyond browsers and apps: Claude Code is logged out immediately too, and so are tokens made for CI with `setup-token`. This is part of what logging out of all active sessions does when you trigger it from Settings > Account at claude.ai.